Order matters when a platform helps customers apply to Anthropic for Enterprise Frontier Safeguards (EFS). If its offering is non-promptable, finding out which customers it can serve with EFS precedes every link. After that, each customer receives "Apply from a vendor's link." Some customers will say that the user profile for their internal use is linked already, and nothing more is needed for it. For the rest, the platform waits until they're ready and then creates an enrollment link for that profile.